# Questions and answers on receiving Managed Agents webhooks

**What shape does the request body have?**
When a Claude Managed Agents resource changes state, Anthropic POSTs a small JSON envelope to your HTTPS endpoint. At the top level are `type`, `id`, `created_at` and `data`. The first is the string `"event"`, the second is the event's identifier, the third is a timestamp like `"2026-03-18T14:05:22Z"`, and the last is an object describing what happened.

**Both the envelope and `data` have a `type`. Which one drives routing?**
The inner one does. The outer `type` says only that the body is an event, whereas `data.type` gives the specific kind, such as `session.status_idled` or `session.status_terminated`. Route on `data.type`.

**Must the endpoint reply with 200?**
No particular code is required within the success range. Any 2xx status acknowledges the delivery, so 200 and 204 both work.

**Can the same event arrive more than once?**
Yes, because deliveries can be retried. The top-level `id` belongs to the event and not to the delivery, which means each retry repeats it without change. That makes it the key for deduplication.

**What should happen when a duplicate shows up?**
Skip the work and still acknowledge. In a Flask route using the Anthropic Python SDK, where `event` comes from `client.beta.webhooks.unwrap()` and `seen_event_ids` is a set that your application keeps:

```python
if event.id in seen_event_ids:
    return "", 204
seen_event_ids.add(event.id)
```

The repeated request gets a 204 like any other, and the code that branches on `data.type` runs only for an ID that has not been seen before.